**Design note: a Workspace detail view built on Get Workspace**

An internal admin tool shows one Workspace per screen, using the JSON returned by the Claude API's beta Get Workspace endpoint. The layout groups the top-level fields of the endpoint's example response.

*Header.* `name` supplies the title and `display_color` supplies a color swatch, since it is a hex code like `"#6C5BB9"`. `type` needs no space on screen.

*Identifiers.* Four fields go in a copyable list, and their formats in the example response tell them apart: `id` has the prefix `wrkspc_`, `external_key_id` has `ekey_`, `user_profile_id` has `uprof_`, and `compartment_id` is a UUID.

*Dates and labels.* `created_at` and `archived_at` are timestamps such as `"2024-11-01T23:59:27.427722Z"`. `tags` is an object of string pairs, for instance `"env": "prod"` and `"team": "platform"`, so the view loops over its keys.

*Nested settings.* `data_residency` and `inference_data_privacy` are objects and get their own panels. The second one has an extra level of nesting:

```json
"inference_data_privacy": {
  "human_review": { "type": "disabled" },
  "safeguards_storage": { "type": "internal" },
  "transcripts_storage": { "type": "internal" }
}
```

None of its three members is a bare string. Each is an object holding a `type`, so the panel reads `inference_data_privacy.human_review.type`. In the example that path yields `"disabled"`, and the matching paths for `safeguards_storage` and `transcripts_storage` both yield `"internal"`.